Which workspace spent the most on Claude, and which API key or service account sent those requests? Questions like these are answered by narrowing or grouping usage and cost data along dimensions such as model, workspace, API key, or the user or service account responsible for a request. Claude Console and Claude Enterprise organizations get that breakdown from the Usage and Cost Analytics API, which is in beta with the header `analytics-usage-cost-2026-08-24`.